# How to check a Claude API request before sending it

A 400 Bad Request from the Claude API has the error type `invalid_request_error`. It is not retryable, so the way to avoid it is to validate the request structure before the call goes out.

**1. Make sure the body is well-formed JSON.** Malformed JSON in the request body produces a 400.

**2. Include the three required parameters.** Leaving out `model`, `max_tokens` or `messages` is rejected with a 400.

**3. Check each value.** `model` must be a valid model ID, `max_tokens` must be a positive integer, and `messages` must be a non-empty array. A parameter of the wrong type, such as a string where an integer is expected, also causes a 400, as does an empty `messages` array.

A small Python check of a request body covers the presence and value rules:

```python
def check_request(body, valid_model_ids):
    for name in ("model", "max_tokens", "messages"):
        if name not in body:
            raise ValueError(f"missing {name}")
    if body["model"] not in valid_model_ids:
        raise ValueError("model is not a valid model ID")
    if type(body["max_tokens"]) is not int or body["max_tokens"] <= 0:
        raise ValueError("max_tokens must be a positive integer")
    if not isinstance(body["messages"], list) or not body["messages"]:
        raise ValueError("messages must be a non-empty array")
```

Here `valid_model_ids` is a collection that your application supplies.

**4. Review the `anthropic-beta` header, if you send one.** A correct body can still get a 400 because of this header. The Claude API rejects a value that does not exist, and it also rejects a value that is not enabled for your organization. Both produce one message: ``Unexpected value(s) `<value>` for the `anthropic-beta` header.`` Because the wording is identical, check the spelling of the value as well as whether your organization has it enabled.